**The CB Insights plugin for Claude is just for VCs, right?**

No, venture capitalists are only one of three groups named in the CB Insights listing in the Claude marketplace. The listing says the plugin is built for corporate strategists seeking acquisition targets, VCs screening deal flow, and business development teams hunting for new partners. It also addresses a wider audience with the condition "If your work involves private companies." A strategist looking for a company to acquire or a business development team looking for a partner is therefore as much an intended user as an investor reviewing deals.